**Q: We process Zoom meetings in batches and care more about cost than catching every reconnect. Is there a lighter configuration for an RTMS bot?**

There is. The RTMS (Real-Time Media Streams) bot example in the Zoom plugin, a partner-built Claude plugin in anthropics/knowledge-work-plugins, includes a conservative profile meant for cost-sensitive batch processing:

```bash
export RTMS_CONNECTION_MAX_ATTEMPTS=3
export RTMS_CONNECTION_RETRY_DELAY_MS=10000     # 10s
export RTMS_RECONNECT_MAX_ATTEMPTS=2
export RTMS_RECONNECT_BASE_DELAY_MS=5000        # 5s
export RTMS_KEEPALIVE_INTERVAL_MS=15000         # 15s
```

Compared with the defaults, it tries less often and waits longer. Initial connection attempts drop from 5 to 3 with ten seconds between them, mid-stream reconnection attempts drop from 3 to 2 starting from a five-second delay, and keep-alive pings go out every fifteen seconds instead of every five.